Sending a message to a self-hosted Claude Managed Agents session is a way to bring lost tools back, since your server retries most failed connections every turn. Repair the underlying connection or authentication problem beforehand. For a target within your own network, that includes checking your server's permission to reach a private address. These steps apply when an agent's MCP tools are missing, which happens because a session proceeds without the tools of an unreachable MCP server.